**Q: The agent running `/claude-api build-eval` offered to whip up a quick `index.html` with my pass rates. Sounds handy. Should I let it?**

Ask it to run the skill's report builder instead. In the Claude API skill's eval workflow, the deliverable is the `report.html` that one of the two builders in `shared/evals/report/` generates, and a hand-written HTML index does not replace it. The builders are `build-report.mjs` (the full viewer, usually absent) and `build-report-lite.mjs` (always extracted with the skill), and they run with `node` or `bun`.

If neither runtime is installed, the fallback is still not custom HTML. It is a markdown table computed from `results.jsonl`, plus the trace file paths. When you want something the report lacks, such as a chart, request it as an extra page beside the deliverable.